A résumé-feedback service wraps every Claude call in one error handler, written on the belief that any wrong customer identifier fails the same way on whichever cloud serves the request.

The identifier is a user profile ID, and how it's checked depends on the platform that receives it. Only some platforms check the ID on every request. On Microsoft Foundry deployments hosted on Anthropic, an ID from your Claude API organization returns a `400` until the organization holding your Foundry resource is linked. Claude Models on Google Cloud (Google managed) rejects a malformed ID with a `400`, as does Amazon Bedrock on the requests that can carry a user profile ID, yet success on those two doesn't confirm that the ID matches one of your profiles.

Handle errors per platform, and send only IDs of user profiles you created, from accounts and projects you linked.